`client.on()` registers event listeners in the Zoom Video SDK for Web, which is event-driven. The Zoom plugin's web reference says an app must listen for five events: `user-added` when a participant joins, `user-removed` when one leaves, `user-updated` when state such as mute or video changes, `peer-video-state-change` when another participant's video turns on or off, and `connection-change` when the connection state changes.

```javascript
client.on('connection-change', (payload) => {
  // payload.state: 'Connected' | 'Closed' | 'Reconnecting' | etc
});
```